# Reply to finance: why output tokens rose after we enabled `drop_block`

You asked about the higher Claude API usage for our `claude-opus-5-6` workload. This model has preserved thinking, meaning that each block of Claude's reasoning is valid only while the content before it stays unchanged. Our code edited earlier content, and requests began failing with a 400 error that says the block "is bound to a different conversation". We responded with the beta header `anthropic-beta: thinking-binding-controls-2026-08-01` and this setting:

```json
{
  "thinking": {
    "type": "adaptive",
    "block_binding": {"prefix_mismatch_behavior": "drop_block"}
  }
}
```

Requests now succeed, and `input_transformations` lists each block the API dropped. Dropping has two costs. Claude can use additional output tokens to work out reasoning it can't read anymore, and the prompt cache is invalidated from the first dropped block onward. Output quality and latency can be affected as well.

How long the increase lasts depends on how often we change things. After a single change, the old blocks are dropped on each following request, and thinking produced after the change is kept. When something changes every turn, each turn loses the thinking of earlier turns and the increase recurs. Anyone planning to rely on the setting should first run evals on their own workload.

We considered undoing the edit, which works for a recent change. It would make the earlier thinking valid again, but the thinking produced since would fail and would have to be removed or dropped.

The setting is meant for existing conversations that hold a change under repair, and for planned drops such as one following our own summary. We won't leave it on to mask an edit our code keeps making, and we can stop sending it once the invalid blocks have left the history.